A primary school teacher needs just one award this week, for a pupil who won the spelling contest. At the end of term he will need a diploma for every child in the room. He would like to know if the same tool handles both requests.

The Certificate Maker plugin in the Claude marketplace includes a component called certificate-maker, and its description covers both cases. It says to use the component "when someone wants a certificate, an award or a diploma to print, a single one or one for each name on a list." The examples it gives include an award for a sports team, a school class or a medal ceremony.

For the teacher, the spelling prize is the single case. The end-of-term diplomas are the list case, in which Certificate Maker makes one page per pupil in the same design.